**What example does the Claude Cookbook's cost optimization guide actually work through? I'd rather not read another list of abstract tips.**

"Cost Optimization on the Claude API," published in the Claude Cookbook on August 9, 2026, is built around one running example: a claims adjuster agent for Acme Insurance. Acme is a fictional auto-insurance company, and the scenario was chosen to embody the kind of case Anthropic's Applied AI team might face in the field. The guide is a Python notebook that uses Anthropic's Python SDK, with `claude-opus-5` as its default model, and it is eval-driven, applying the Claude API's cost levers one at a time. Running every cell costs about $40 in API credits, so the guide recommends running cells live only when you want to experiment with the inputs.